**Our team doesn't write code. I'm guessing Claude agents in Notion are really only useful for engineers, right?**

That guess is mistaken. Anthropic's case study says Notion's agent orchestration, built on Claude Managed Agents, serves both technical and non-technical teams. For non-technical teams, Claude generates client deliverables such as presentations, brand strategy decks and sample websites. Engineering teams use it for prototyping: a product manager records a meeting note, Notion transcribes it into action items, and Claude writes the code. The artifacts, meaning the finished files and outputs that Claude creates, span formats including code, PowerPoints, PDFs and websites.